**Q: Environment variables are the normal place for secrets, right? I was going to paste my token into the cloud environment's variables, or maybe into the setup script.**

Avoid both for a Claude Code cloud environment. Its environment variables and its setup script (the script that runs before Claude starts working) are readable by anyone who uses that environment. The environment dialog says this in its note under **Environment variables** and warns against putting secrets there.

In an Anthropic-hosted environment, use a network secret for any key the agent proxy can attach. You add the key once on the environment, and the proxy attaches it to requests for the hosts you list. A key the proxy can't attach is the case that stays in an environment variable.